**A WAF in front of a Claude connector's identity provider**

A WAF (web application firewall) placed in front of an identity provider can break the OAuth flow of a Claude connector. Claude's discovery requests to the authorization server come from the same IP range as its requests to the remote MCP server, namely Anthropic's published egress range. The authorization server's host must be reachable from that range too. A reachable MCP server is therefore no guarantee, since the WAF can still stop discovery at the identity provider.